A consultant advises two clients, one selling to the general public and one selling software to other companies. He wonders whether a single AI support provider serves both kinds of business. Decagon, a customer support platform that builds its AI agents with Claude, does.

Anthropic's Decagon case study says that Decagon powers support for both B2C companies, which sell to consumers, and B2B companies, which sell to businesses, across multiple industries. It names an example at each end of that range. Eventbrite is the consumer platform, and Rippling is the business software. The consultant can point his consumer client to Eventbrite and his software client to Rippling as companies whose support Decagon powers with Claude.